In invalidity mode, the `/claim-chart` skill in Anthropic's claude-for-legal repository tells Claude to flag grounds beyond §102 and §103. For §101 it cites *Alice Corp. Pty. Ltd. v. CLS Bank Int'l*, 573 U.S. 208 (2014) and *Mayo Collaborative Servs. v. Prometheus Labs., Inc.*, 566 U.S. 66 (2012). §112 ¶ 1 covers written description and enablement (*Amgen Inc. v. Sanofi*, 598 U.S. 594 (2023)), §112 ¶ 2 covers definiteness (*Nautilus*), and §112 ¶ 6 covers means-plus-function structure. Unenforceability grounds, namely inequitable conduct, prosecution laches and assignor/licensee estoppel, are attorney-only flags.